**Flashcards: reading the Verification Portal during an EFS application**

These cards cover Enterprise Frontier Safeguards (EFS, in beta) on Claude Platform, Claude Platform on AWS and Claude Models on Google Cloud (Anthropic managed). The data retention exemption lets an organization that has Legacy zero data retention (Legacy ZDR) use supported Covered Models, the models that require data retention, under Legacy ZDR.

**Front:** No application appears, only a button such as **Accept terms** or **Set up organizations**.
**Back:** The company is already eligible and moves to Finish setup.

**Front:** You submitted, and the page reads **In review**.
**Back:** The submission went through.

**Front:** You submitted, and a message says the organization isn't eligible yet.
**Back:** Nothing was sent, so Anthropic won't issue a decision.

**Front:** **Approved**, next to **Finish setup**.
**Back:** Continue to setup.

**Front:** **You're approved**, next to **Set up organizations**.
**Back:** The company can't get the EFS terms, so click **Contact support** for EFS. The exemption remains obtainable in Finish setup where Legacy ZDR applies.

**Front:** **Setup isn't open for this organization yet**.
**Back:** Approval came through, but this organization can't accept the terms. Click **Contact support**.

**Front:** The decision shows **Not eligible yet**, and the page says when you can apply again.
**Back:** Anthropic didn't approve the application, or the approval ended. Wait for that time, then click **Apply again**.

**Front:** The same status, with no time given.
**Back:** Click **Contact support**.

**Front:** You got the exemption through this application. Do Cyber Verification Program requests fall under it?
**Back:** They don't. An exemption from the EFS application excludes them.